**I've got Projects and Skills figured out, but my actual work lives in other tools. Can Claude reach into those and do things, or only read what I upload?**

Connectors are the Claude feature for that. They expand Claude's reach in two ways: they make information gathering seamless, and they can give Claude the ability to perform actions right inside the tools where your work is happening. That role is separate from the two features you already know. Projects store knowledge that Claude references, and Skills define processes that Claude executes. When your need is to collect information or to have Claude act within a tool you already use, look at connectors.